An approval screen with a "confirm all" button needs care on a self-hosted Claude Managed Agents server. Unless the session has async tools, which are exempt, the code behind the button should loop over the pending tool calls and send a separate request for each. Combining confirmations, or adding a message or tool result to the same request, makes the server answer `400`. The event that this rule covers is `user.tool_confirmation`.